A manufacturer deploys everything to its cluster as plain manifests, including the Claude Enterprise MCP tunnel behind its parts-catalog assistant. While chasing a problem, a developer looks for a way to rerun the tunnel's setup and is puzzled that it never runs.

This is expected. Whether setup runs depends on the tunnel's certificate option. When that option is your own server certificate, setup doesn't run. Deployments made with `kubectl apply` require that option, so on such an install setup doesn't run, and running it again isn't an available fix.

The condition is tied to the certificate option, so the same holds for a Helm, Argo CD or Docker Compose install that uses its own server certificate. Before planning a setup rerun for any Claude Enterprise MCP tunnel, the developer checks which certificate option the install uses.